**Per-model Messages API limits during a run**

Messages API rate limits are where the model requests of a workflow run are counted in Claude Managed Agents (beta). A workflow run executes an agent-written program whose agents work in threads, and each thread's requests go against the organization's limits for the model that thread uses. The organization's other traffic counts toward the same limits. Two remedies exist: leave room for a run, or request higher limits.